Diego is writing an onboarding note for an intern at a small software studio, and he needs the daily routine for getting their Zoom App up and testable on a laptop.

The Debugging Guide in the Zoom plugin for Claude describes a common workflow that uses two terminals. One runs the server and the other runs ngrok, the HTTPS tunnel that Zoom Apps need for local development:

```bash
# Terminal 1: Start server
npm run dev

# Terminal 2: Start ngrok
ngrok http 3000
```

With both running, the intern follows five steps:

1. Copy the ngrok URL.
2. Update the URLs in Zoom Marketplace if it changed, which happens on every restart with free ngrok.
3. Open the Zoom client.
4. Click the app in the sidebar or during a meeting.
5. Check ngrok's local request inspector for request logs.